`Anthropic.APIError` marks the dividing line in the retry pattern for a streaming beta tool runner in the Claude TypeScript SDK. Wrap the `for await` loop in `try`/`catch` and rethrow API errors. Other failures, such as unparseable tool input or a connection dropped mid-stream, lead to re-issuing the turn with a new runner made from `runner.params`. A counter that resets after each completed turn limits consecutive failures.

```typescript
for (let attempt = 0; ; attempt++) {
  try {
    for await (const messageStream of runner) {
      await messageStream.finalMessage(); // check stop_reason here
      attempt = 0;
    }
    break;
  } catch (err) {
    if (err instanceof Anthropic.APIError || attempt >= 2) throw err;
    runner = client.beta.messages.toolRunner({ ...runner.params });
  }
}
```